Guidance from the ABA, state bars, ILTA, CLOC and NIST, policies from peer firms or peer companies, current state AI laws, the EU AI Act and, where they apply, sector regulators make up the material Claude is told to search the web for before drafting a firm's AI usage policy. The search targets what is current and relevant to the deployment context. It is a step in policy-starter, a skill of the ai-governance-legal plugin in Anthropic's claude-for-legal repository.